**Q: Length limit on the math teacher plan in `k12-lesson-differentiation`? And what gets cut if it runs over?**

The teacher plan document (`id: teacher_plan`) is capped at 3 pages, which the skill's math reference in anthropics/k12-teacher-skills translates to a budget of about 1,200 words rendered.

When a draft is too long, Claude is told to tighten the tier sections and the overview before touching the closers, meaning Flexible Grouping, Why this works, and Next Steps. Two parts are protected outright: "Why this works (1)" and "Why this works (2)" are required and cannot be dropped to meet the budget. Each explains one specific tier design choice and the reasoning behind it, so tier section prose is cut first.